**Two checks around deploying the Claude Office add-in, compared**

The `/claude-for-msft-365-install:setup` wizard, which walks an enterprise admin through pointing the Claude Office add-in at the organization's own cloud, involves two checks near the end of a run. They catch different problems.

*Model reachability* is checked before deployment. According to the wizard, a manifest that points at an unenabled model deploys fine and then fails silently at the first user message. Claude is therefore told not to move on to deployment until it has the evidence that matches the admin's path:

- **Gateway** (the add-in talks to the organization's LLM gateway): a 200 from a 1-token probe request.
- **Vertex AI**: a model confirmed as showing "Enabled".
- **Bedrock**: a test prompt that still gets an answer 15 minutes after the first one.

*Manifest validity* is checked again by the Microsoft 365 Admin Center when `manifest.xml` is uploaded. If the upload errors, the wizard says to re-run `npx office-addin-manifest validate`, the check from the manifest-generation step that should have caught the fault.

A successful upload does not replace the reachability check, since a manifest aimed at an unenabled model still deploys.

Both ends of this stage leave an entry in the setup log, the file where Claude records each run. The verified model name is logged once reachability is confirmed. After deployment, Claude's final action is to append the final manifest path and the assignment scope.